`finalMessage()` is a method on the stream returned by `client.messages.stream({...})` in the Claude TypeScript SDK. Awaited after the `for await` loop over events, it gives the complete message. Token usage is available on that object, for example as `finalMessage.usage.output_tokens`.

```typescript
const stream = client.messages.stream({
  model: "claude-opus-5-6",
  max_tokens: 64000,
  messages: [{ role: "user", content: "Hello" }],
});

for await (const event of stream) {
  // Process events...
}

const finalMessage = await stream.finalMessage();
console.log(`Tokens used: ${finalMessage.usage.output_tokens}`);
```